Whether a plant can make a requested part depends on the materials it works with, the processes it runs, its size envelope, the tolerances it has demonstrated and the certifications it holds. In the Claude for Manufacturing plugin, those five items form the capability profile recorded during `onboarding`. Comparing an incoming request with that profile is the first step of the bid/no-bid process in the plugin's `customer-inquiry-intake` skill.